**dataset.json and starting the evaluation**

`dataset.json` is the file that holds the test cases for the Python evaluation pipeline in the Claude Academy course "Claude with Amazon Bedrock". Executing the pipeline takes two steps. The file is opened for reading and parsed with `json.load`, and the parsed dataset is passed to `run_eval`, the function that runs every test case against Claude and returns the collected results.

```python
with open("dataset.json", "r") as f:
    dataset = json.load(f)

results = run_eval(dataset)
```